**Q: My main Claude Code session spawned teammates and then started writing the code itself. How do I make it hold off?**

This happens sometimes with agent teams, the experimental Claude Code feature enabled by `CLAUDE_CODE_EXPERIMENTAL_AGENT_TEAMS=1`. Your main session is the team lead, whose role is to coordinate work, assign tasks, and synthesize results. Occasionally the lead begins implementing tasks on its own instead of waiting for the teammates, which are the other Claude Code instances in the team.

The fix is a direct instruction. When you notice the lead doing the implementation, send it a prompt like this one:

```text
Wait for your teammates to complete their tasks before proceeding
```